At a makerspace, the laser-cutter reservation page is supposed to make members re-enter their Claude credentials if they logged in long ago. The developer added the usual re-login flags to the login link, yet testers are never asked to sign in again.

This is how signing in with Claude (beta) behaves. Neither `prompt=login` nor `max_age` makes the person sign in to Claude again, so an app can't force a new Claude sign-in with them.

What the platform does provide is the time of the last sign-in, in the `auth_time` claim. The reservation page should include `openid` in `scope` so that it receives an ID token, read `auth_time`, and apply its own rule to the result, such as asking a member to confirm the booking with staff. The two parameters should not be counted on as a check.